Moving a federated job from the Anthropic SDK to the `ant` CLI changes how the workspace gets into the token exchange. If the job's Claude federation rule is enabled for more than one workspace, or for all, exporting `ANTHROPIC_WORKSPACE_ID` is no longer enough on its own, as the CLI forwards it only by way of a federation profile. Adding `--workspace-id` doesn't help, because the exchange never sees that flag. The fix is a federation profile containing `workspace_id`, selected by putting its name in `ANTHROPIC_PROFILE`.